A game developer is setting up two automatic checks in Claude Code. One should judge whether a shell command Claude is about to run looks reckless. The other should confirm that the level files Claude says it updated really changed. He isn't sure whether both need the same kind of hook.

The deciding question is where the evidence lives. Every Claude Code hook receives input data about its event. When that input alone is enough to decide, as with judging a command that the input contains, a prompt hook (`type: "prompt"`) fits: it sends the prompt and the input to a Claude model in one call.

When something must be verified against the actual state of the codebase, by inspecting files or running commands, an agent hook (`type: "agent"`) fits, since it spawns a subagent with tools. His level-file check belongs there. Agent hooks are experimental and may change.